Before shipping a load-testing assistant built on a minimal sample shell wrapper, a developer asks what happens if Claude requests a script that spawns several workers and then hangs. The sample has no answer.

Anthropic's minimal Python `BashSession` example for the Claude API's bash tool (`bash_20250124`) leaves the timeout out, and a complete implementation has to add it. When a command hangs, the timeout must kill the shell and every process it started, then restart the session. The example prepares for this at launch:

```python
self.process = subprocess.Popen(
    ["/usr/bin/env", *unset, "/bin/bash"],
    stdin=subprocess.PIPE,
    stdout=subprocess.PIPE,
    stderr=subprocess.STDOUT,
    start_new_session=True,
    text=True,
)
```

Here `unset` holds flags that strip Anthropic credentials from the environment. `start_new_session=True` gives the shell its own process group, which allows a timeout to kill every child. Afterward, the application tells Claude what happened through a `tool_result` with `is_error` set to `true`.